**`enable_web_search` and the tool list in commerce-agents**

`enable_web_search` is a config setting of the reference shopping and merchant agents in the anthropics/commerce-agents repository. It is off by default, and turning it on adds the web search tool. The setting is one part of a broader rule from the commerce-trust-safety skill: the tool list is a function of the config. Two other mechanisms fall under the same rule. The SDK runtimes allow-list the registered tool names, and the manifests enable tools one by one.